Given the ID of a file that Claude generated, a Ruby program can save it locally in one line. Decide on the destination first, in your own code, because the file's own name should not be used as the path. The contents come from the Claude Files API's `download` method followed by `.read`, and `File.binwrite` stores them. This uses `client.files` in Anthropic Ruby SDK 1.64.0 or newer.

```ruby
destination = "downloads/generated-001"
contents = client.files.download(file_id).read
File.binwrite(destination, contents)
```